**Your AWS config file says `us-west-2`, your TypeScript client disagrees**

A developer keeps `us-west-2` in `~/.aws/config`, has no `AWS_REGION` variable, and builds a TypeScript client for Claude on Amazon Bedrock with keys only. The requests travel to `us-east-1`, because `@anthropic-ai/bedrock-sdk` skips that file when choosing a region and falls back to its own default. Exporting `AWS_REGION` corrects this. So does naming the region in code:

```typescript
import AnthropicBedrock from "@anthropic-ai/bedrock-sdk";

const client = new AnthropicBedrock({
  awsAccessKey: "<access key>",
  awsSecretKey: "<secret key>",
  awsRegion: "us-west-2"
});
```

Temporary credentials add `awsSessionToken`. The region option of the `AnthropicBedrock` constructor is `awsRegion`.